**Decision guide: local or remote session endpoints in the Compliance API**

The Compliance API returns transcripts of Claude Enterprise sessions through two endpoint families. Both accept the same credential: a Compliance Access Key, created in claude.ai, with the `read:compliance_user_data` scope. The kind of session decides which family to call.

| Session | Family |
| --- | --- |
| Cowork on a user's machine | Local |
| Claude Code on a user's machine | Local |
| Other sessions on users' machines or in Claude add-ins | Local |
| Cowork running in the cloud | Remote |
| Claude Tag started in Slack | Remote |
| A session in the new projects experience | Remote |
| Claude Code cloud session outside a project in the new projects experience | Neither |

Every local row carries one condition: the user must have been signed in with their Claude Enterprise account when running the session.

The last row deserves attention, since a cloud session looks like a natural fit for the remote family. Claude Code cloud sessions are returned only when they belong to a project in the new projects experience. The rule extends to Claude Code cloud scheduled tasks, because each run of one is a cloud session. Such runs usually do not come back, although a run belonging to that kind of project can, and the `project_ids[]` filter is the relevant parameter.

After choosing a family, check the maturity of coverage for the product. The endpoints are stable for Cowork, Claude Code, and Claude for Microsoft 365 sessions. Coverage is in beta for Claude Science, Claude in Chrome, Claude Tag, the new projects experience, and the Claude add-ins for Google Docs, Google Sheets, and Google Slides.